Managers at a consulting firm lose track of expense claims in their inboxes. The internal tools developer wants each claim to show up in chat with its details and two buttons, one for yes and one for no.

The approval workflow pattern in Zoom's `zoom-erp-chatbot-sample`, shown in the Zoom plugin's Team Chat samples reference, sends this message:

```javascript
{
  "head": { "text": "Expense Approval Required" },
  "body": [
    { "type": "fields", "items": expenseFields },
    {
      "type": "actions",
      "items": [
        { "text": "Approve", "value": `approve_${expenseId}`, "style": "Primary" },
        { "text": "Reject", "value": `reject_${expenseId}`, "style": "Danger" }
      ]
    }
  ]
}
```

The `fields` block holds the expense details, and the `actions` block holds the buttons. "Approve" uses the style "Primary" and "Reject" uses "Danger". Each button's value joins the decision and the expense ID with an underscore, so a click tells the bot both what was chosen and which expense it concerns.